Diego trains new warehouse hires, and his written explanation of the returns process goes unread. He would like a short animated walkthrough that he can save as a video file, but he has no animation skills.

The Motion template for Claude artifacts, which is in beta, suits the job. Picked as the starting point for a new artifact, it makes animated explainers, charts, and walkthroughs from the user's own content and exports them as MP4 video. Diego supplies his returns write-up, builds the walkthrough, and exports the MP4.

Motion is available only on Team and Enterprise plans. It is on by default on Team and off by default on Enterprise. Diego's employer is on Enterprise, so an Owner or Primary Owner, or someone in a custom role with the appropriate admin permissions, must turn it on under Templates in Organization settings > Artifacts.